**Q: After switching from Claude Opus 4.8 to Claude Opus 5, some short prompts suddenly show cache writes. We changed nothing but the model. Why?**

Claude Opus 5 halves the minimum cacheable prefix. Opus 4.8 only caches a prefix of at least 1024 tokens, while Claude Opus 5 starts at 512. Prompts whose marked prefix falls between those two sizes were being skipped silently on Opus 4.8: the `cache_control` marker was present, the Claude API raised no error, and `cache_creation_input_tokens` stayed at 0.

On Claude Opus 5 the same markers take effect and create cache entries, with no code change required. Those writes are billed at 1.25× base input with the default 5-minute lifetime, or 2× with the 1-hour one.